**Two subsidiaries, two clouds, two readiness checks**

Fatima supports developer tooling for a company with one subsidiary on Google Cloud and another on Azure. Both want Claude working in their GitHub repositories through their own cloud accounts, and she must tell each what has to exist first.

Claude Code GitHub Actions supports both clouds, and each has its own model-access prerequisite.

For Google Cloud's Agent Platform, the subsidiary needs a project in which the Agent Platform API is enabled and which has access to Claude models. Its workflow then sets `use_vertex: "true"` on the `anthropics/claude-code-action` step.

For Microsoft Foundry, the other subsidiary needs a Foundry resource that contains a Claude model deployment. Its workflow sets `use_foundry: "true"`.

Both teams also need repository admin access and permission to create identity resources in their cloud.